**Recovering from `thread_not_found` by replaying**

`thread_not_found` is the 404 error code that a message thread can return when you send an async tool result in the Claude Messages API. To recover, replay the conversation from your own copy in a new create request, the request that starts a thread, and include the result. A create request accepts every result that a request without `thread` accepts. The new thread can also expire, and on some threads each request with a later result returns the error again.